**Troubleshooting Claude Code connections, credentials, and limits (August 2026 releases)**

**Claude Code on Vertex AI retries for minutes before failing.**
Check whether your Google Cloud credentials are expired or missing, then check your version with `claude --version`. Version 2.1.228 (August 11, 2026) improved Vertex AI credential handling so that expired or missing credentials failed within seconds instead of retrying for minutes.

**Claude Code on Bedrock uses a cross-region inference profile you didn't want.**
The profile can be derived from `AWS_REGION`. Version 2.1.224 (August 7, 2026) added the `ANTHROPIC_BEDROCK_REGION_PREFIX` environment variable, which let you prefer a specific cross-region inference profile over the derived one.

**The limit-reached message doesn't say which gateway cap you hit.**
Gateway spend-limit support reached the usage warning in 2.1.225 (August 8, 2026). With it, the message named the cap, its reset time, and the operator's message. The feature required the gateway to be on 2.1.225, so ask the operator which version the gateway runs.

**A Remote Control failure notice disappears before you can read it.**
Before 2.1.224, a connection failure produced only an 8-second toast. That release added a persistent failure indicator with details and a reconnect shortcut.

**An attached web or mobile client seems to pause silently, or a dead session stays listed.**
Both were addressed for Remote Control in 2.1.224. Attached clients began to see compaction progress and the post-compaction boundary, and `/clear` resets propagated to them. When a fresh session was created after compaction or `/resume`, the stale server session was archived.